A 90,000-token prompt and a 120,000-token prompt sent to the same model in a batch can fall under different rates. The shorter one is billed at $0.05 per million input tokens and $0.25 per million output tokens, and the longer one at $0.25 and $1.25. A prompt of exactly 100,000 tokens still gets the lower pair. This fivefold step applies to Claude Haiku 5.5 on Claude's Message Batches API, where the batch price is split into two tiers by prompt length.